**Q: I assume most of a coding agent's tool calls are edits. Is that how it goes with Claude Code?**

Not in the example from the Claude Academy course "Claude with Amazon Bedrock." There, Claude Code was asked to add a test for a specific corner case of `document_path_to_markdown`, and it made four tool calls:

- two to read existing files
- one to update a file
- one to run tests

Three of the four calls only gathered information from the environment. Just one, the file update, modified it. The breakdown illustrates the "observe first, then act" pattern, in which an agent works to understand the existing codebase before making changes. The same pattern appears consistently in both Claude Code and Computer Use.